**Getting feedback on a buggy function from Claude**

Suppose a function named `add` returns `a - b`. To have `claude-sonnet-5` catch the mistake, a TypeScript script stores the function's text in a variable, places that variable in a user message after "Review this code:", and describes a terse senior reviewer in the system prompt. All of it goes into one `messages.create` call to the Claude API, and the full file is roughly 20 lines. With `client` from the Anthropic TypeScript SDK's `new Anthropic()`:

```typescript
const buggyCode = `
function add(a, b) {
  return a - b;
}
`;

const response = await client.messages.create({
  model: "claude-sonnet-5",
  max_tokens: 2048,
  system: "You are a terse senior code reviewer. Give feedback in one paragraph.",
  messages: [
    { role: "user", content: `Review this code:\n${buggyCode}` },
  ],
});
```